Net worth, probability of success and goals reported by the planning platform MoneyGuide appear in an advisor's review prep doc exactly as returned, placed as color within Planning Opportunities rather than given a separate plan section. No plan probability, funded status or Monte Carlo result is calculated or made up to accompany them. That restriction is written into `/pre-meeting`, the meeting-prep skill of Anthropic's Claude for Financial Advisors plugin.